Support agents at a furniture maker report an odd fault. Web pages load fine in the browser inside Claude Desktop, but Claude cannot work with them. The administrator, Callum, enabled that browser last week on the company's third-party (3P) deployment, behind a firewall that blocks unlisted hosts.

The firewall is the place to look. The built-in browser, allowed by `builtinBrowserEnabled` (since version 2.2553.0), checks the addresses of public sites against Anthropic's site safety list, which is on `releases.claude.com`. When a check fails, users can still browse the site, but Claude's page tools stay off for it. That matches what the agents see.

Callum should allow `releases.claude.com` through the firewall so that the checks can complete. Any administrator who sets this key needs the same firewall rule:

```json
{ "builtinBrowserEnabled": true }
```